After every outage, a site reliability engineer files a write-up, and after every rolled-back change he notes what went wrong. The records accumulate, yet the automated reviewer on his team's code does not get any better at spotting such mistakes. He wants that history to do some work.

Among the announced topics of Anthropic's webinar "How the Claude Code team does code review," scheduled for November 18, 2026, is how to turn past incidents and reverts into an eval that improves a team's reviewer over time. An eval is an evaluation, a test of how well a system performs, and a revert is a merged change that was later undone. The raw material for this eval is the team's own record of failures, the kind the engineer already collects. Morgan Westlee Lunt, PM on Claude Code, was named to lead the session.